"Tests only. Treat it as experimental." is how Anthropic's README describes the `claude` review mode of its NVIDIA OpenShell policy reference. Tests were also the only exercise given to admission's check of web tools, MCP servers and listed agents, using the SDK's types for the session's resolved agent. OpenShell 0.1.2 with its Docker driver was the sole release and driver tested. These limits describe the openshell-policy quickstart, a reference implementation meant for reading and adapting.